**Finding every place a repository still promises Python 3.9**

A repository can commit to an interpreter version in several files at once. The container may build from `python:3.9`, the CI matrix may test `3.9`, tox or nox may define an environment for it, and the package metadata may carry it in trove classifiers or in `requires-python = ">=3.9"`. Each of these five spots must move to 3.10 or later for the project to take up version 1.x of `anthropic`, the Claude API's Python SDK. Ending 3.9 support should be agreed on by the maintainers and never slipped in silently.